Two hours into a debugging conversation, Noor has Claude Code well acquainted with a flaky caching layer. She now wants to explore a riskier rewrite as a side path. Her usual workaround is to open a fresh session and explain the whole problem again.

Forking is the better fit, because it branches off an existing Claude Code session. There are two ways to do it. From inside the session, Noor runs:

```
/branch
```

From the command line, she resumes the session by its ID and adds the fork flag:

```
claude --resume <session-id> --fork-session
```

Here `<session-id>` stands for the ID of the session she wants to branch from. The slash command suits the moment when she is already in the conversation, and the CLI form suits starting from a shell prompt.